**Where do EFS transcripts end up in S3? I assume whoever puts them there can also fetch them.**

They are stored under the `transcripts/` prefix, and that assumption doesn't hold. For an Enterprise Frontier Safeguards (EFS) customer-held Amazon S3 bucket, the setup template creates an IAM role named `anthropic-efs-${RoleDigest}-transcripts`. Through it, Anthropic can do three things with transcripts: write them, list them and permanently delete them. Reading is absent, as the role's policy grants no `s3:GetObject` action at all. The separate review role, `anthropic-efs-${RoleDigest}-review`, can't open a transcript either, because its read grant covers only `review-cases/*` and `review-responses/*`.